**`end_before_start` and `duration_mismatch`**

`end_before_start` and `duration_mismatch` are flags that downtime rows carry from the consolidated dataset used by the Claude for Manufacturing plugin's `daily-production-report` skill. The first marks a row that ends before it starts. The second marks a duration that disagrees with the row's own start and end. The skill treats such a row as having no trustworthy minutes: they are held out of every total and of the minutes ranking, the row still counts as an event, and the exclusion is stated beside the ranking. Claude never picks a figure for it. When reading the export raw, the condition is tested in code.